**The team lead can stop early**

The lead of a Claude Code agent team is the session that coordinates work, assigns tasks to teammates, and synthesizes their results. It can stop early, deciding that the team is finished before all tasks are actually complete. When you see this happen, tell the lead to keep going. Agent teams are experimental and disabled by default, and teammates can also stop early, typically after encountering errors.